**Q: I keep sending the same PDF to Claude on every request. Is there a way to send it once and reuse it?**

Yes, the Claude Files API exists for this. You upload the file one time, receive a file ID, and then point to it by `file_id` inside the content blocks of your Messages API requests. The same ID works across many calls, so you avoid re-uploading. In Python (Anthropic SDK 0.124.0 or later):

```python
import anthropic
from pathlib import Path

client = anthropic.Anthropic()
uploaded = client.files.upload(file=Path("report.pdf"))

block = {
    "type": "document",
    "source": {"type": "file", "file_id": uploaded.id},
}
```

Put `block` in the content list of a user message for each question you ask about the report. The Files API isn't offered on Amazon Bedrock or Google Vertex AI.